AI Fluency for Scientists (beta) on Claude Academy includes a three-tab exercise on goal framing. The learner opens claude.ai in three browser tabs and pastes a prompt into a different chat in each. The prompts match except for the learner's goal: to learn more about how AI works, to accelerate their work using AI, or to improve the quality of their work using AI. Each asks Claude for a step-by-step plan, and the learner then compares the answers.